An engineering manager's company already runs Claude Code with `DISABLE_TELEMETRY` set and gathers usage data in its own OpenTelemetry collector. She would like to know how developers rate their sessions and has been circulating a spreadsheet to ask.

Claude Code has a built-in "How is Claude doing?" session quality survey, and `CLAUDE_CODE_ENABLE_FEEDBACK_SURVEY_FOR_OTEL=1` routes it to her collector. Ratings are emitted only as OTEL events to the configured collector, and no survey data goes to Anthropic in this mode.

```bash
export CLAUDE_CODE_ENABLE_FEEDBACK_SURVEY_FOR_OTEL=1
```

The variable takes effect only when `CLAUDE_CODE_DISABLE_NONESSENTIAL_TRAFFIC`, `DISABLE_TELEMETRY`, or `DO_NOT_TRACK` is set, and does nothing otherwise. Her setup qualifies. She also checks two things that take precedence over it: `CLAUDE_CODE_DISABLE_FEEDBACK_SURVEY` and her organization's product feedback policy.